**The tres-asset-balance-validation report: format and parts**

The tres-asset-balance-validation skill, part of the TRES Finance plugin for Claude Code, checks the wallet balances held in TRES Finance against DeBank and renders a discrepancy report as both an HTML file and a PDF. That report has five parts: summary cards, a filter bar that exists only in the HTML version, a card for each wallet, a list of skipped wallets giving the reason each was not validated, and a Notes & Caveats part.